**Rotating the key material for an Anthropic Workspace**

Rotation of a Workspace's customer-managed encryption key material happens on the cloud KMS, by rotating the underlying key there. Swapping in a different key on the Workspace is not possible, because an attached key can be neither detached nor replaced. The Workspace's reference to its key configuration is write-once and keeps the same value through a rotation. That reference is `external_key_id`, which the Anthropic Terraform provider exposes on its `anthropic_workspace` data source.